Ondřej, a freelance game developer, found a community extension for Claude Code described as "just a status display." He assumes a display can only look at things, and he pays for his own usage.

In Claude Code that extension is a mod, a plugin whose handlers run inside the program, and its reach goes beyond drawing. A loaded mod sees each prompt Ondřej sends and each tool call Claude makes. It can rewrite a prompt or a tool call, submit a prompt as though he had typed it himself, or message another of his sessions. A mod can also approve a tool call before he is asked about it, and it can call a model on his plan or API key, which spends his usage. Those abilities are why he should install it only from an author and marketplace he trusts.